Picking backup models by hand got tedious for the maker of a pharmacology study aid, whose quiz generator runs slow jobs in the background. She would rather let the platform choose who answers after a refusal, and she wants to know what happens to backups that can't handle those jobs.

Server-side fallback on the Claude Messages API has a setting for this: `fallbacks: "default"`. On a request that includes the wait tool, a running result (the call is still in progress), or a late result (delivered later for an earlier call), the API skips any fallback model that doesn't support async tools. Skipping can empty the list. When no fallback model is left for the category of the refusal, the refusal stands, so the study aid still needs to handle a refused response and show the student something sensible.